Spend limits, which cap a workspace's monthly spending, are not available for the default workspace on two platforms: Claude Models on Google Cloud (Anthropic managed) and Claude Platform on AWS. The default workspace is the one that every organization has and that cannot be renamed, archived or deleted. On those two platforms, it cannot be given a workspace spend limit.